A streaming service has a script that swaps the API keys Claude uses from Slack, storing each key's record ID in a config file. After an admin pasted a new key in by hand, the stored ID was out of date.

In Claude Tag, how a Bundle credential's secret is replaced decides both the Activity Feed event and the ID. A request to the Claude Tag API (beta, Claude Enterprise organizations only) records `ccr_agent_proxy_credential_updated` and leaves the `id` unchanged. When a person enters the secret in claude.ai, the event is `ccr_agent_proxy_credential_rotated` and a new `id` is assigned.

This Python snippet updates a stored ID from a parsed rotation event:

```python
if rotated["previous_credential_id"] == stored_id:
    stored_id = rotated["credential_id"]
```

A monitor that watches only for rotated events would miss the script's own replacements through the API.